A logger that should see tool calls regardless of which tool is involved needs no pattern at all. In the Claude Agent SDK, a hook entry containing only its `hooks` list applies no tool-name filter, an arrangement called an omitted matcher. The TypeScript example registers your own `globalLogger` callback that way on `PreToolUse`, and the Python equivalent of the entry is `HookMatcher(hooks=[global_logger])`.

```typescript
const options = {
  hooks: {
    PreToolUse: [{ hooks: [globalLogger] }]
  }
};
```